**`users.remove` and `users.signOut` (Anthropic TypeScript SDK, beta)**

`client.beta.organization.users.remove(userID)` is the beta method of the Anthropic TypeScript SDK that removes a user from the organization. It sends DELETE `/v1/organizations/users/{user_id}` and returns a `UserRemoveResponse`. `client.beta.organization.users.signOut(userID, { ...params })` is a different beta method that signs a user out. It sends POST `/v1/organizations/users/{user_id}/sign_out` and returns a `BetaOrganizationUser`. `remove` takes only the user ID, while `signOut` also has a parameters object.

```ts
client.beta.organization.users.remove(userID)                 // UserRemoveResponse
client.beta.organization.users.signOut(userID, { ...params }) // BetaOrganizationUser
```